A customer support lead at a booking company wants Claude to look at the company's monitoring data in Grafana Cloud. An engineer beside her set this up without asking for any new role, and she wonders what she needs before trying it herself.

The Claude marketplace listing for the Grafana Cloud plugin gives three requirements:

1. A Grafana Cloud account.
2. Acceptance of the Grafana Assistant terms and conditions, which an administrator must give.
3. The Assistant Cloud MCP User role for the person using the plugin.

The third item can explain the engineer's easy start. Users with Editor or higher have the Assistant Cloud MCP User role by default. If the support lead's access is below Editor, that default does not cover her, and she still needs the role. The administrator's acceptance of the terms is a separate condition that the role does not replace.